**Older MCP servers keep working without a TTL**

An operator running a Model Context Protocol (MCP) server built before time-to-live hints existed may wonder whether the new caching field breaks it. It does not: a server that omits the field goes on functioning as before, since nothing that already existed in the protocol, neither field nor behavior, was changed or taken out. The field in question is `ttlMs`, a freshness period in milliseconds, and the guarantee is stated in SEP-2549. That proposal was created 2026-04-09 and holds Final status, so changes made after finalization are found only in the current specification and its changelog.